Reference history, in the date-window rules of Claude for Manufacturing's `data-consolidate` skill, covers `purchase_orders` and their receipts, `maintenance_work_orders`, `ncrs` and `lots`. When a join is narrowed to the date overlap, these records are kept for a lookback before the window start: the Plant context's lookback if one is set, otherwise 180 days, stated as a default and not plant-set. They are labelled as history and never counted in the window's totals. A record is never put in Class 7 (outside the window) because narrowing removed the history that explains it.